An insurance-claims intake tool needs an upload validator so that adjusters hear about a bad file before anything is sent to Claude. The developer can build it from the three requirements of Claude Platform's PDF support. First, the file must be a standard PDF, neither password-protected nor encrypted. Second, the request may be at most 128 MB on the first-party Claude API; other platforms set their own size limits. Third, a request may hold up to 600 pages, dropping to 100 when the request's context window (the amount of content the request can hold, in tokens) is under 1M tokens. Checking each file alone is not enough. The size and page limits apply to the whole request payload, so every attached claim PDF and any other content sent with them counts toward the totals.